Dana administers Claude for a logistics-software firm and needs a fresh place for one group of customers' API traffic, as part of offering zero data retention (ZDR) on Covered Models under Legacy ZDR. She expects it to inherit the limits she tuned on an existing workspace.

Creating the workspace in the Claude Console is short. Signed in as an organization Admin or Owner, she goes to the Workspaces page, clicks "Create workspace," enters a name such as "Eligible customers," and clicks "Create workspace" again to finish. She repeats this for each group of traffic.

Her expectation about inheritance is wrong, however. New workspaces don't copy settings from other workspaces. Before sending any traffic, Dana should check data residency, spend limits and rate limits on each workspace she created.